"Yes, and switch to default (ask each time) for this session" and "No" became the two options on one Claude Code card with version 2.1.326, released November 16, 2026. The arrow keys and Enter chose an option, while typed text moved to No. The card that took this two-choice form was the one for approving a subagent's plan.